**Auto-connect** and **Auto-connect with your identity provider** are two switches in the OAuth settings of a managed MCP server in Claude Desktop 20.10192.0 or later, for servers set to **Bring your own client**. Each signs a user in without a click, and each stays off until an administrator turns it on. **Auto-connect** (key `oauth.autoConnect`) uses the user's Windows account. **Auto-connect with your identity provider** (key `oauth.enterpriseManaged`) relies on the identity provider at which the user signs in to Claude Desktop.